A help desk analyst gets two tickets. Claude refused to open someone's OneNote page, and another user saw a blocked file's name in search results.

Both are expected when `sensitivityLabels`, the list of blocked Purview labels, is set on the `microsoft365` entry of `managedMcpServers` in Claude Desktop on 3P (third-party). The connector refuses OneNote, Loop and Whiteboard items. Search can show a blocked file's name or an email's headers until Microsoft indexes the label.

Files are checked by extension. Email and its attachments are checked by the email's label, and Word, Excel, PowerPoint and PDF attachments also by their own label, except .doc, .xls and .ppt.

The connector does not check new files, new email, calendar events, Teams messages, site pages, meeting transcripts, or files in a folder that is moved, copied or deleted. Older versions block only files, or nothing.